**Q: How does the Marketing plugin's performance-report skill decide which recommendations come first?**

It uses a 2x2 matrix that crosses impact with effort. The skill, in Anthropic's knowledge-work-plugins repository, labels the four cells this way:

| | Low Effort | High Effort |
|---|---|---|
| **High Impact** | Do first | Plan for next sprint |
| **Low Impact** | Do if time allows | Deprioritize |

A change that promises high impact for low effort goes to the front as "Do first", and a high-impact one needing high effort is "Plan for next sprint". Among low-impact items, the low-effort ones are "Do if time allows" and the high-effort ones are "Deprioritize".